**The `third-party` value and skill spend fields**

`third-party` is a `plugin_name` value in Get Plugin Usage, an endpoint of the Claude Enterprise Analytics API. It could appear for some plugins that Anthropic did not make, because the API did not get their names in chats reached by the November 20, 2026 session change.

```json
"plugin_name": "third-party"
```

Skills with missing names were affected in Get Skill Usage, where their spend could leave out those chats. `estimated_overage_spend` could be lower, and `attributed_list_price` could be lower or `null`.